A florist who sells bouquets online wants a small window to appear on her shop site inviting visitors to join her mailing list. She has a logo, two brand colours and a typeface, but no designer, and most of her customers browse on their phones. Popups Design & Copy - Automations.app, a plugin listed in the Claude marketplace, addresses this kind of job. According to its listing, it takes two inputs, a website URL and a brand kit, and turns them into three things: a popup design, the popup copy, and HTML previews that are mobile-ready. She would supply her shop's address along with her logo, colours and font as the brand kit. The mobile-ready HTML previews suit her because her buyers arrive mostly on small screens.